**Finding schema problems before any request is sent**

Because Claude structured outputs accepts only part of the JSON Schema language, it helps to learn early that a schema falls outside it. A Java developer gets that check with no request sent. The Claude Java SDK builds the schema from a class automatically, aiming for the supported subset, and validates the result locally. The API repeats the scrutiny on its side, validating the schema when the request arrives. The local check is performed by `outputConfig(Class<T>)`, called for example as `outputConfig(BookList.class)` for a schema class named `BookList`.